**Starting a roadmap from nothing**

Three inputs are needed before Claude builds a brand-new product roadmap: a timeframe, a format and a list of initiatives. The timeframe choices are a quarter, a half or a year. The format choices are Now/Next/Later, quarterly columns, or a layout aligned to OKRs (Objectives and Key Results). Asking for these is the instruction under "Create new roadmap" in roadmap-update, a skill in Anthropic's Product Management plugin.